How Claude Code authenticates affects its status under Anthropic's Business Associate Agreement (BAA). Terminal use through a Claude Enterprise sign-in can qualify with either the HIPAA configuration or zero data retention (ZDR). Another setup has a single route, which is ZDR enabled, and only qualified accounts can take it. That setup is Claude Code used with a Claude Console API key.